Hana has written "Any update on our submission?" and is about to send it to Anthropic. Her message doesn't say which Claude directory listing she means or which company account it came from.

Her first step should be to check the status in the Claude directory developer portal at claude.ai/directory/manage. If it shows **Scanning** or **In review**, Anthropic acts next and nothing is waiting on her. Review time isn't fixed.

If she still needs an answer, her message should include three things: the listing's name, the organization she submitted from, and the status the portal shows. For a plugin bundle she sends it through **Get help** or **Contact Anthropic** in the plugin's menu, and for an MCP connector she emails `mcp-review@anthropic.com`.